`comment-tracker.yaml` is a file in Anthropic's claude-for-legal regulatory-legal plugin, stored beside gap-tracker.yaml at `~/.claude/plugins/config/claude-for-legal/regulatory-legal/comment-tracker.yaml`. The comments skill owns it. Two skills write to it: reg-feed-watcher, which automatically logs NPRMs (notices of proposed rulemaking), and the comments skill, which tracks comment decisions that users initiate. The gap-surfacer skill neither reads nor cross-references the file. Anyone who changes its schema must update both of its actual consumers.